`inquiry_state` is a required enum on the intake form in the claude-for-manufacturing plugin, with the values `open`, `stale` and `superseded`. The `customer-inquiry-intake` skill never sets it to `closed` or `declined`. When the state is `stale`, the form also requires `stale_since`, a timestamp with zone. Replies from the customer go in the optional `answers_received` list, each with its date and `source_ref`. An answer revises the inquiry it belongs to and never opens a new one.